**Is `org:billing_attribution` the organization-wide, more powerful version of `billing:attribution`? The `org:` prefix made me think so.**

No. `org:billing_attribution` is a deprecated scope in Linked billing, the beta feature of Claude Platform OAuth that lets your customers pay for the Claude usage in your product through their own Claude organization. An OAuth app can have it if the app was created before `billing:attribution` existed, so its presence reflects the app's age. It also gives you less to work with. A customer who approved only `org:billing_attribution` gets no token of their own, and you bill them only as the operator service account, the identity that your back end authenticates as. To give that customer their own tokens, you move them to `billing:attribution offline_access` through a new approval.